To stop a Message Batch that was already submitted to the Claude API from Java, pass its ID to the cancel method on the batches service. A Message Batch is a set of Messages API requests handled asynchronously. In the Claude Java SDK the method is `cancel`, reached through `client.messages().batches()`, and it hands back a `MessageBatch` whose `processingStatus()` can be read at once.

```java
// batch is the MessageBatch from an earlier create call
MessageBatch canceled = client.messages().batches().cancel(batch.id());
System.out.println(canceled.processingStatus());
```